**What will appear on disk once eval hill-climbing gets going?**

*Complete beginner. I'd like a map before `/claude-api hillclimb` starts creating things in my Claude project.*

Starting fresh, the default tree looks like this:

```
.claude/hillclimb/<flow>/
  _state.json
  metrics.md
  narrative.md
  trajectory/
  baseline/
  v1/
  v2/
```

Three files sit at the top: loop state plus report config, the rubric of what each metric means, and a running summary. `trajectory/` holds per-case scores over time, `baseline/` holds the starting-point run, and each round of change-then-rerun gets its own folder, `v1/`, `v2/` and onward.

The loop runs for multiple rounds, possibly over several sessions. Writing all this down means an interruption doesn't lose the work, and you can see the history of what was tried.